For Claude to be off in a Slack channel, give the channel its own value saying so. Taking the channel out of Claude Tag leaves its on or off state to inheritance, which means Claude may show up again. In Terraform, with Anthropic's provider and the beta Claude Tag API (Claude Enterprise organizations only), leave the `anthropic_beta_claude_tag_slack_channel` resource in place, retain its other settings, and apply `enabled = false`:

```hcl
settings = {
  enabled = false
  # keep the channel's other settings here
}
```